**Why does `focus: false` throw in my Claude Code mod?**

*I passed `focus: items.length > 0` to `$.ui.open`, as with any boolean flag. With an empty list I get `ui.open: focus is true or left out`. What gives?*

These fields aren't ordinary booleans. `focus`, `closeOnEscape` and `holdToasts` accept the value `true` and nothing else, so `false` raises an error like the one you saw. Turning one off means leaving it out of the object entirely.

For a conditional setting, add the field only when the condition holds. This JavaScript requests keyboard focus only when `items` has entries:

```javascript
const pane = { id: 'hello-tabs', title: 'Hello tabs' }
await $.ui.open(items.length > 0 ? { ...pane, focus: true } : pane)
```

The same pattern works for `closeOnEscape` and `holdToasts`.